**Q: What keeps some workloads away from frontier AI, in Salesforce's view, and what would change that?**

Meir Amiel, Salesforce's President and Chief Trust and Infrastructure Officer, named three reasons in an interview Anthropic published on December 18, 2026. Organizations are "understandably hesitant" to bring some workloads to frontier AI because the data is highly sensitive, the environment is regulated, or their trust requirements are especially high. He described the opportunity as continuing to raise the trust bar across four areas: security, privacy, governance, and customer control. The aim, he said, is that more organizations can use these capabilities safely and with confidence. Amiel added that there is still more work to do.